**Leaving an MCP resource unattached doesn't hide it from Claude**

Content that Claude shouldn't read has to stay out of an MCP server's resources altogether. It might seem that a resource, a piece of data such as a document, reaches Claude only when a person picks it with @ in Claude Code. That step guarantees Claude receives the data, but it isn't the only route. Claude is able to discover and open resources without help, because Claude Code ships with built-in tools for listing and reading them.